The dcf-model skill in Anthropic's financial-services repository puts a case selector cell in the header of its DCF (discounted cash flow) sheet, where 1 means Bear, 2 means Base and 3 means Bull. Below it, a formula displays the name of the selected case. The Market Data section that follows is not case dependent. It holds the current stock price, shares outstanding, market cap calculated by formula, and net debt, or net cash if the figure is negative.